An analyst at a news publisher wants alert emails to link back to the admin screens, so a developer copied the full address from the browser bar into the configuration. The publisher runs a self-hosted Managed Agents server, where emails from risk detection, the feature that reviews agent sessions, need `console.url` set in order to link to the console.

The value has to be an `https` address made of only the scheme, host, and port. Two log messages cover the mistakes:

- `console.url is not an https URL`: switch to an `https` address.
- `console.url carries a path`: remove the path.

A pasted value such as `https://agents.example.com:8443/some/page` should be trimmed to:

```
https://agents.example.com:8443
```

The developer then restarts the server.